**How often Claude Desktop's Code tab asks for a new sign-in**

A sign-in request up to about once a month is normal for local, WSL, and SSH sessions in the Code tab of the Claude Desktop app. The count is per account and organization on each computer, and it is the same whether or not single sign-on (SSO) is in use. The trigger is a session that needs a new saved sign-in when your last sign-in wasn't recent, and the app then presents a card reading `Sign in again to continue`.